A communications assistant uses Claude Desktop mostly to tidy short announcements and fix formatting. His allowance drains sooner than he would like, and his workaround is to switch to a lighter setting once a conversation has already run long.

Claude for Government users get more from their allowance by making that choice at the start. He should pick the model before he begins the conversation. For simple work like his announcements, he can choose a smaller model or a lower **Effort** level, both available in Claude Desktop's model picker.

The timing matters because changing either the model or the **Effort** level in a long conversation can use extra allowance. His late switch may be costing him part of what he hoped to save.